**Where the signed facts about your user are**

Learning who just signed in with Claude takes one field of the token response. In Sign in with Claude (beta), that response lists `token_type`, `expires_in`, `scope` and two tokens. The `access_token` isn't needed for sign-in. The other token is a JWT that holds claims, meaning facts about the user, under Anthropic's signature, and your back end must validate it before reading those claims for any purpose. Look for it under the name `id_token`.